Priya's sales operations team has a meeting number and a password for each weekly call, and she wants her Linux program to enter those calls under its own display name.

The Zoom plugin in Anthropic's knowledge-work-plugins repository shows the join step in its Meeting SDK Linux guide. After authenticating, the bot builds a `JoinParam`, sets `userType` to `SDK_UT_WITHOUT_LOGIN`, and fills the fields under `join_param.param.withoutloginuserJoin`:

```cpp
JoinParam join_param;
join_param.userType = SDK_UT_WITHOUT_LOGIN;
auto& params = join_param.param.withoutloginuserJoin;
params.meetingNumber = meeting_number;
params.userName = "Transcription Bot";
params.psw = meeting_password;

meeting_service->Join(join_param);
```

The `meetingNumber` field holds the meeting number, `userName` holds the bot's name, and `psw` holds the password. Priya should confirm these names before relying on them, because the guide treats this step as flexible and warns to check the SDK version for the exact field names.